**Q: Account-wide hourly caps for manual starts and API calls across all my Claude Code scheduled tasks?**

There are two, each 100 per hour for your account. **Run now** and setting a one-off task to run again share one count of 100. API fires, meaning HTTP POSTs to a task's own endpoint, have their own 100, counted separately from **Run now**.

Go over either one and the action fails until the limit resets; neither has overage. A per-task limit applies as well: each task allows 30 per hour, shared by all three actions. These limits are separate from subscription usage, and they may change while cloud scheduled tasks are in research preview.